Thirty thousand people at Syracuse University, meaning every student, faculty member and staff member, were given Claude in a rollout that ran over two years. The figure comes from the title of a Claude Enterprise customer Q&A published by Anthropic, "Why Syracuse University gave Claude to 30,000 students, faculty, and staff." The person who led the effort was the university's Senior Vice President and Chief Digital Officer, Jeff Rubin.